Python as the only capability marks the older generation of Claude's server-side sandbox, while Bash commands and file operations mark the present one. A developer reading an inherited Claude API integration can tell which generation of the code execution tool it uses from the tool's `type` string. A value of `code_execution_20250825` or later, which includes `code_execution_20260120` and `code_execution_20260521`, means Bash and file support. The Python-only legacy version appears as `code_execution_20250522`.